**Q: What can I actually do with Slack workspaces for Claude Tag through the Claude API?**

The Claude API has three beta organization endpoints for Claude Tag Slack workspaces, all under `/v1/organizations/claude_tag/slack_workspaces`:

```
GET  /v1/organizations/claude_tag/slack_workspaces        List Slack Workspaces
GET  /v1/organizations/claude_tag/slack_workspaces/{id}   Get Slack Workspace
POST /v1/organizations/claude_tag/slack_workspaces/{id}   Update Slack Workspace
```

List Slack Workspaces is a GET on the collection and returns the set-up workspaces that your organization owns. Get Slack Workspace is a GET on a single `{id}` and returns that workspace with its settings. Update Slack Workspace uses POST on the same `{id}` path and changes the settings that the workspace stores.